# Reference: compaction and preserved thinking, read model by model

Compaction and preserved thinking is a Messages API beta that lets thinking blocks stay valid in the turns kept after an API-written summary. Availability is easiest to remember as one full list with exceptions.

The full list has nine models: Claude Fable 5.2, Claude Mythos 5.2, Claude Fable 5.1, Claude Mythos 5.1, Claude Opus 5.6, Claude Opus 5.5, Claude Sonnet 5.6, Claude Sonnet 5.5 and Claude Haiku 5.5. All nine have the beta on the Claude API. Claude Models on Google Cloud (Google managed) and Microsoft Foundry (hosted on Anthropic) carry the same nine. The remaining three platforms each list fewer:

| Model | Claude Platform on AWS | Amazon Bedrock | Microsoft Foundry (hosted on Azure) |
| --- | --- | --- | --- |
| Claude Fable 5.2 | Beta | Not listed | Not listed |
| Claude Fable 5.1 | Beta | Beta | Not listed |
| Claude Mythos 5.2 | Not listed | Not listed | Not listed |
| Claude Mythos 5.1 | Not listed | Not listed | Not listed |
| Claude Opus 5.6 | Beta | Not listed | Not listed |
| Claude Opus 5.5 | Beta | Beta | Beta |
| Claude Sonnet 5.6 | Beta | Not listed | Beta |
| Claude Sonnet 5.5 | Beta | Beta | Beta |
| Claude Haiku 5.5 | Beta | Beta | Beta |

Reading down the first column, Claude Platform on AWS has seven models, which is the full list minus the two Mythos models. The second column shows that AWS is not one answer: Claude Fable 5.2, Claude Opus 5.6 and Claude Sonnet 5.6 work on Claude Platform on AWS, yet Amazon Bedrock lists none of them. In the third column, Azure-hosted Foundry has four models (Claude Opus 5.5, Claude Sonnet 5.6, Claude Sonnet 5.5 and Claude Haiku 5.5), against nine for Foundry hosted on Anthropic.